**How long should I wait for server pods to disappear before renaming?**

*Kubernetes restore of self-hosted Claude Managed Agents. I was going to `sleep` for a bit after scaling down.*

Let `kubectl wait` do it, with a 90-second limit. This step comes after the dispatcher and sandbox pods are stopped in each environment, and it assumes `$server` holds the name of your server Deployment:

```bash
server=$(kubectl -n cma-server get deployment -l anthropic.com/role=server -o jsonpath='{.items[*].metadata.name}')
kubectl -n cma-server scale deployment/$server --replicas=0
kubectl -n cma-server wait --for=delete pod -l anthropic.com/role=server --timeout=90s
```

Scaling sets the Deployment to zero replicas, and the wait watches pods labeled `anthropic.com/role=server` in `cma-server` until they are deleted. The database renames follow.